Tomás inherited a Model Context Protocol (MCP) server whose forms label their options through a list called `enumNames`. A colleague tells him that this approach was replaced, and he fears that the change broke every form overnight.

The proposal behind the change was not designed that way. SEP-1330, created on 2025-08-11, described its changes to `EnumSchema`, the MCP schema for a fixed list of values, as non-breaking minor improvements. The existing schema based on `enumNames` was marked "Legacy" and remained supported for the time being. The plan was to mark it deprecated once MCP had a proper deprecation strategy. The proposal suggested `TitledSingleSelectEnumSchema` as the standards-compliant alternative.

SEP-1330 records the design as accepted and omits later protocol changes. To learn where `enumNames` stands today, Tomás should read the current MCP specification and its changelog.